# Design note: a batch status board on Claude Platform on AWS

**Goal.** A team wants one screen that shows the state of its Message Batches. The data comes from List Message Batches (`GET /v1/messages/batches`), an endpoint in the beta reference of the Claude API.

**Request.** On Claude Platform on AWS the call goes to a regional host, is signed with SigV4, carries a session token, and names the workspace in the `anthropic-workspace-id` header:

```bash
curl https://aws-external-anthropic.$AWS_REGION.api.aws/v1/messages/batches \
    -H 'anthropic-version: 2026-10-21' \
    --aws-sigv4 "aws:amz:$AWS_REGION:aws-external-anthropic" \
    --user "$AWS_ACCESS_KEY_ID:$AWS_SECRET_ACCESS_KEY" \
    -H "x-amz-security-token: $AWS_SESSION_TOKEN" \
    -H "anthropic-workspace-id: $ANTHROPIC_AWS_WORKSPACE_ID"
```

**Columns.** Each object in the response's `data` array becomes a row, built from the fields seen in the endpoint's sample response:

- Identity: `id`, with values such as `msgbatch_013Zva2CMHLNnXjNJJKqJ2EF`. The `type` field, `"message_batch"` in the sample, is not displayed.
- State: `processing_status`, for example `"in_progress"`.
- Progress: one column for each key of `request_counts`, namely `succeeded`, `errored`, `processing`, `expired` and `canceled`.
- Times: `created_at` in the row itself, with `ended_at`, `expires_at`, `cancel_initiated_at` and `archived_at` in a detail view.
- Results: `results_url`. In the sample response it has the shape `https://api.anthropic.com/v1/messages/batches/{batch id}/results`. The board displays the value as returned and does not assemble it.

**Paging control.** The board shows a "load more" button while `has_more` is `true`. That flag refers to the page direction that was requested, so after a request made with the `before_id` cursor it describes results in that backward direction.